After switching a workflow to short-lived credentials, an infrastructure engineer named Hana finds that the new login method is not being used. The step still contains the old key line that she never deleted.

That leftover line explains the problem. In the Claude Code Base Action, Workload Identity Federation exchanges the workflow's GitHub OIDC token for a short-lived access token. The README warns against setting `anthropic_api_key` or `claude_code_oauth_token` alongside the federation inputs, because a static credential takes precedence and federation will not be used.

The README's example sets three federation inputs: a rule ID beginning with `fdrl_`, an organization UUID, and a service account ID beginning with `svac_`.

```yaml
uses: anthropics/claude-code-base-action@beta
with:
  prompt: "Your prompt here"
  anthropic_federation_rule_id: fdrl_xxxxxxxxxxxx
  anthropic_organization_id: 00000000-0000-0000-0000-000000000000
  anthropic_service_account_id: svac_xxxxxxxxxxxx
```

Hana removes `anthropic_api_key` and confirms that the job has the required `id-token: write` permission.